The exam-forecast skill in the claude-for-legal law-student plugin writes its result to a Markdown file in the plugin's configuration directory, organized by class and dated:

```
~/.claude/plugins/config/claude-for-legal/law-student/exam-forecasts/[class]/forecast-[YYYY-MM-DD].md
```

Here `[class]` stands for the class being forecast and `[YYYY-MM-DD]` for the date. The skill's instructions say the saved forecast is framed as a weighting heuristic, meaning a guide for dividing review time, and not as a prediction of the exam.